**Q: Here's an odd one. A teammate was still looking at the approval prompt for our deploy tool when the Claude Managed Agents session got interrupted. She clicked approve anyway, and the deploy ran. Why?**

Your client is probably the simple Python streaming loop for custom tools (beta), the synchronous loop over `client.beta.sessions.events.stream(session.id)`. When an interrupt closes a call before the tool has started, that loop still runs the tool. Its `ask` branch waits for your `approved_by_user` function, sends the `user.tool_confirmation`, and then runs the tool on approval:

```python
approved = approved_by_user(event.name, event.input)
# send user.tool_confirmation
if approved:
    text = call_tool(event.name, event.input)  # runs even if the call was closed
```

The `async` reference custom tool loop handles this situation. It requires Python 3.11 or later and `anthropic` 2.19.0 or later.